# Onboarding Letter: Your First Message Batch Job in Rust

Welcome to the team. The job you are taking over sends its prompts to Claude through the Message Batches API, using the Anthropic Rust SDK. A Message Batch is a group of requests that you submit together and whose answers you collect later. Here is what I wish I had known on my first day.

Everything goes through one handle, taken from the SDK client:

```rust
let batches = client.messages().batches();
```

The work then falls into four stages. You first build the requests, then submit them with `batches.create(requests).await?`. After that you call `batches.retrieve(&batch.id).await?` repeatedly until the batch has ended, and finally you read the answers from `batches.results(&batch.id).await?`.

In the building stage, each request is a `BatchCreateRequest`. Think of it as an envelope with two things on it: a name that we choose, set with `.custom_id(id)`, and the contents, set with `.params(params)`. The contents are a `BatchCreateRequestParams` value.

```rust
BatchCreateRequest::builder().custom_id(id).params(params).build()
```

Please do not treat submission as the moment the answers come back. A batch may need as long as 24 hours, so record its id as soon as `create` returns:

```rust
let mut batch = batches.create(requests).await?;
println!("Created {}", batch.id);
```

Both the status checks and the results call take that id, which is why we keep it somewhere more lasting than a terminal window.

The id has one more use. Sooner or later you will submit a batch and notice a moment later that the prompts were the wrong ones. When that happens, cancel it:

```rust
batches.cancel(&batch.id).await?;
```